Suppose an operator restores a database backup of self-hosted Claude Managed Agents and later finds that a session has lost `/workspace` files it still needed. One mechanism that can cause this is idle cleanup, which removes a session's workspace files when the session has gone unused for a configured period. A restore is not the only trigger for the problem. Deployments running 0.17.x or an earlier release are exposed to the same unwanted deletion.